Domain entries in a Claude Tag Bundle allow or block requests to named hosts, and they fit three needs: letting Claude call a service that requires no credential, such as a status API; stopping Claude's requests to a host; and auditing which hosts a Bundle allows or blocks. A service that requires a key or password calls for a credential instead, since a request that a credential matches needs no domain entry. The Claude Tag API that manages entries is in beta, for Claude Enterprise organizations only.